Nico Christie is a co-founder of Fundamental Research Labs and leads Shortcut, its AI-powered spreadsheet tool. Christie previously worked in financial consulting, where a team could spend weeks iterating on a single model before getting client sign-off. In Anthropic's case study of the company, Christie said, "AI is coming for spreadsheets now the same way it did for coding."